**I run my own agent loop and keep one "skipped" message constant for both browser and desktop calls. Fine?**

You need two separate strings. With the computer toolset (beta, Claude Python and TypeScript SDKs), once a computer call fails, the remaining computer calls in that turn are skipped and answered with this text:

```text
Not executed: an earlier computer action in this turn failed.
```

The SDK's tool runner, which runs the agentic loop for you, sends that answer on its own. A loop that you write has to send it for each skipped computer call, word for word, without paraphrasing. Skipped calls from the browser toolset are answered with a different text, so a single shared constant is wrong for one of the two toolsets.